**I'm new to this space and keep seeing companies describe themselves in one line. How does Cyera describe what it's building, and what would a team actually use it for?**

On its Claude Marketplace listing, Cyera says it is building "the trust layer powering enterprise AI transformation." The listing gives two uses for that layer. Teams use it to control exactly what data their AI can reach, and they use it to govern what happens next. The first use is about access, and the second covers what follows once the AI has reached the data. Both the phrase and the two uses are Cyera's own description of itself.